A new hire named Priyanka taps a task link from her manager on a brand-new phone. A web page opens, and the branch, the planning setting, and the model her manager mentioned are not applied.

This is what happens when the Claude mobile app isn't installed. A `https://claude.ai/code/new` link then opens in the browser, which reads the prefill parameters for claude.ai/code and ignores `branch`, `mode`, and `model`. In the link below, those last three parameters have no effect in the browser:

```text
https://claude.ai/code/new?repo=acme/web-gateway&branch=main&mode=plan&model=claude-sonnet-5-5
```

Priyanka installs the Claude app for iOS or Android, signs in with the claude.ai account she uses for Claude Code, and opens the link again. For `model`, she needs iOS version 1.261109 or later or Android version 1.261118 or later.